Reading $0.81 USD as a control figure would be a mistake. Those no-change sessions used default effort from start to finish, and two went through a second compaction. The comparable numbers cover sessions that rose from low to default effort and gained one tool: $0.75 USD when that happened just after compaction, $0.92 USD on the compaction-triggering request, and $0.95 USD mid-session, with accuracy differences inside run-to-run noise. All four figures come from Anthropic's long issue-triage agent sessions on an earlier Claude model without the prefix check.